Puzzle writers at a crossword app spent a season brainstorming clues with Claude in Slack. The channel is being retired, and the developer asked to save those conversations wonders how the saved records will point back to this particular channel.

In Claude Tag, which runs on an API in beta for Claude Enterprise organizations only, transcripts name a channel by its agent ID. That is the identifier to look for when picking out this channel's transcripts.

Timing matters too. The channel is managed by an `anthropic_beta_claude_tag_slack_channel` resource in Anthropic's Terraform provider, and destroying that resource permanently deletes the channel's sessions, memory, settings, and other Claude Tag data. The developer exports every transcript that the writers must keep first, and only then deletes the resource block and runs the `terraform apply` that destroys it.